A community-theatre scheduling app has been assembling its Claude requests as a loose Go map, and a mistyped key slipped through unnoticed. The maintainer wants the compiler to check the request's shape.

The Anthropic Go SDK describes a Claude API message request with a typed struct, `anthropic.MessageNewParams`. Its fields include:

- `Model`, set with a constant such as `anthropic.ModelClaudeOpus5_6`
- `MaxTokens`, a number such as `1024`
- `Messages`, of type `[]anthropic.MessageParam`
- `System`, of type `[]anthropic.TextBlockParam`
- `Tools`, of type `[]anthropic.ToolUnionParam`

```go
message, err := client.Messages.New(context.TODO(), anthropic.MessageNewParams{
	Model:     anthropic.ModelClaudeOpus5_6,
	MaxTokens: 1024,
	System: []anthropic.TextBlockParam{
		{Text: "You help schedule rehearsals."},
	},
	Messages: []anthropic.MessageParam{
		anthropic.NewUserMessage(anthropic.NewTextBlock("Draft a rehearsal reminder.")),
	},
})
```

Types catch misspelled field names but not forgotten ones. The SDK does not check that required body fields are set, and an unset `MaxTokens` is sent as `0`, which the API can accept while returning no output.